**Seeing how many requests in a batch succeeded or errored**

To read the numbers for a Message Batch in the Claude API, call Retrieve a Message Batch (`GET /v1/messages/batches/{message_batch_id}`) and look at the counts in the response. In the example, 100 are listed under `processing`, 50 under `succeeded`, 30 under `errored`, 10 under `canceled` and 10 under `expired`. All five keys hold numbers and sit together in one object, named `request_counts`.